**Q: "Authentication failed" when publishing to the MCP Registry from GitHub Actions. What do I check?**

The answer depends on which login method your workflow uses with the MCP Registry (in preview).

For GitHub OIDC authentication, confirm that the job has the `id-token: write` permission, which OIDC requires:

```yaml
permissions:
  id-token: write # Required for OIDC authentication
  contents: read
```

OIDC needs no dedicated secret, so this permission is the thing to look at.

For the other methods, check the workflow's secrets. GitHub Personal Access Token (PAT) authentication uses a secret named `MCP_GITHUB_TOKEN`, and DNS authentication uses `MCP_PRIVATE_KEY`, which holds your Ed25519 private key.